**Is there a single deny rule in Claude Code that catches a skill no matter what name Claude uses to call it?**

Yes, write the rule in the parameter form, which puts `skill:` before the name inside the parentheses. For a skill called `deploy`, add this to your deny rules:

```text
Skill(skill:deploy)
```

Claude Code then blocks that skill under any of the names Claude might use when invoking it, and that includes the skill's alias and its display name. The parameter form is the one to choose when a skill has several names and you don't want to list each of them in its own rule.